**Q: I like capping Claude's reasoning with a fixed token number. Is that still how it's done on the newest models?**

No. The parameter you're describing is `budget_tokens`, part of extended thinking in the Claude API, and Claude 4.7 and every later model answer a request containing it with a 400 error. It isn't quietly ignored, so remove it before you upgrade. Adaptive thinking takes its place, and effort becomes the setting that governs how deeply Claude thinks. The recommendation to switch begins one step earlier than the error does: move to adaptive thinking on Claude 4.6 and later models, while the rejection of `budget_tokens` applies from Claude 4.7 on.